`user.define_outcome` is an event, and that is the form an outcome takes in Claude Managed Agents (beta). An outcome, a task graded against a rubric, is not a field on `sessions.create()`. Create an ordinary session first, then send the event to it, as in this Python call:

```python
client.beta.sessions.events.send(
    session_id=session.id,
    events=[{
        "type": "user.define_outcome",
        "description": "Build a DCF model for Costco in .xlsx",
        "rubric": {"type": "text", "content": RUBRIC_MD},
    }],
)
```